# Adding a user to a Workspace with the Claude API

Create Workspace Member is an endpoint of the Claude API that makes a user a member of a Workspace and gives that member a role. It belongs to the beta organization endpoints, and it is called as:

```
POST /v1/organizations/workspaces/{workspace_id}/members
```

A request answers three questions, and the answers travel in two different places. The question of which Workspace is answered by the URL: `workspace_id` is a string path parameter that holds the ID of the Workspace, and it is not one of the body parameters. The other two questions, who is being added and in what capacity, are answered by the JSON body. `user_id` is a string containing the ID of the User, and `workspace_role` is the role that the new Workspace Member receives.

| Input | Location | Meaning |
|---|---|---|
| `workspace_id` | URL path | ID of the Workspace |
| `user_id` | Request body | ID of the User |
| `workspace_role` | Request body | Role of the new member |

When the call succeeds, the endpoint returns a `BetaWorkspaceMember` object with four fields: `type`, `user_id`, `workspace_id` and `workspace_role`. The response therefore brings together the three values that the request split between path and body. The `type` field states the object type, and for Workspace Members its value is always `"workspace_member"`.